**What's the full procedure for stopping an agent?**

*Writing a runbook. What order should we follow to stop a running agent on Claude Managed Agents?*

For Claude Managed Agents (beta), use these steps:

1. Send the `user.interrupt` event by itself.
2. If the agent is scheduled, pause its deployment so no new scheduled run starts, or archive the deployment to end the schedule permanently.
3. Rotate any key that might be exposed, at the service that issued it.
4. If workflow runs are open, send a `user.message` asking the agent to stop them, since an interrupt ends no run.
5. Wait for `idle`, because a running session cannot be archived or deleted.
6. Archive the session to keep its history, and delete it when the history is no longer needed.